A pilot customer is trying out a product-catalog translator before its launch. Midway through the month the customer's spending through the app reaches $50 USD, requests stop, and their admin can't raise the ceiling any further.

The translator bills through linked billing, the beta Claude Platform OAuth feature that charges Claude API requests to a customer's Claude organization. Customers can set a spend cap for an app under Linked platforms in the Claude Console, but while the OAuth app isn't live, that cap can't go above $50 USD.

Once the pilot hits it, requests get `402 linked_organization_spend_limit_reached`, and a refusal at $50 USD lasts until the next month begins, measured in UTC. To keep serving the pilot, the developer can resend as the app's operator service account with `bill_to: "self"` in `billing_policy`, unless Anthropic has limited the developer's organization to billing customers.